A finance engineer enabled automatic removal of old tool output for his reconciliation agent, with the limit at 150,000 tokens. A big statement file arrives, and three turns later it is still in the conversation. He suspects a bug.

It is the expected behavior of `clear_tool_uses`, the tool-clearing edit of the Claude API's context editing feature (beta). The edit is trigger-based, so a large result is not removed as soon as it lands. It sits in context until accumulated results push the total past the threshold, and only then does the edit fire. In the Claude Cookbook's cost optimization notebook (August 9, 2026), a ledger raised context to 148,560 tokens on turn 2 under a 150K trigger, context reached 149,850 by turn 5, and it dropped to 14,799 on turn 6. A lower trigger fires sooner, but each clear invalidates the prompt cache from the edited point forward.